The Apollo plugin's `sequence-load` skill closes by offering four next actions on the Apollo.io outreach sequence it just loaded. "Load more" finds and adds another batch of leads. "Review sequence" shows the sequence details and all enrolled contacts. "Remove a contact" uses `mcp__claude_ai_Apollo_MCP__apollo_emailer_campaigns_remove_or_stop_contact_ids` to take out specific contacts. "Pause a contact" re-adds that contact with `status: "paused"` and an `auto_unpause_at` date.